**Q: I built one shared request body with `fallbacks` and want to reuse it for batches, token counts and my SDK client that already has fallback middleware. Any trouble?**

All three uses will fail. The `fallbacks` field belongs to server-side fallback, a Claude API beta on `beta/messages/create`.

Batch processing doesn't accept the field, so strip it from batched requests. Token counting doesn't accept it either. To get counts, count once per model, using each model's ID.

Your middleware is client-side fallback, and the SDK raises an error when a request with `fallbacks` goes through it. Send server-side fallback requests from a client that has no middleware.